**Four controls over a Claude response that includes thinking**

A Claude API Messages request has several settings that seem to govern how much Claude thinks, but each has a separate job. The `thinking` field decides whether Claude reasons in thinking blocks. Effort, set at `output_config.effort`, decides how much work goes into the entire response. Lowering effort reduces cost or latency because the whole response shrinks, thinking included. To get thinking that is deeper or more frequent, raise effort first and then steer the thinking from the prompt.

The `display` field inside `thinking` controls which text the thinking blocks hold, and `"omitted"` keeps thinking text out of responses. The default depends on the model. Claude Opus 4.6, Sonnet 4.6, Opus 4.5 and Haiku 4.5 default to `"summarized"`. The default is `"omitted"` on Claude Fable 5.2, 5.1 and 5, Mythos 5.2, 5.1 and 5, Mythos Preview, Opus 5.6, 5.5, 5, 4.8 and 4.7, Sonnet 5.6, 5.5 and 5, and Haiku 5.5.

The hard limit on output is `max_tokens`. Thinking and text both count against it, and Claude doesn't write past it. The limit applies per request, so every request in a tool loop has its own. A target for a whole agent loop is set with a task budget instead. A request with server tools can call the model more than once, so its `usage.output_tokens` may exceed `max_tokens`.

This request fragment for Claude Sonnet 4.6 sets all four fields:

```json
{
  "model": "claude-sonnet-4-6",
  "max_tokens": 16000,
  "thinking": {"type": "adaptive", "display": "omitted"},
  "output_config": {"effort": "low"}
}
```

Here Claude determines whether and how much to think, works at low effort, returns no thinking text, and stops within 16,000 tokens.